**Q: When a proxy rule is edited, does `hosts` on the update event list just the hosts that were added?**

No, it isn't a diff. The Claude Compliance API activity `ccr_agent_proxy_rule_updated`, returned by `GET /v1/compliance/activities`, records an update to an agent proxy rule, the kind of rule that decides what happens to a session's matching outbound requests. An update replaces everything the rule matches and does, so `hosts` shows the rule's set of host name patterns after the update.

The patterns appear in canonical form: lowercase, with internationalized names in their ASCII encoding, so normalize your own values before comparing. At most 100 entries are included. If the boolean `hosts_truncated` is true, the configured set is larger than the array, and a missing pattern hasn't necessarily been removed.